# Troubleshooting: Claude Code isn't using a newly added MCP server

**Symptom.** You tried to add an MCP (Model Context Protocol) server to Claude Code, but the server's tools don't seem to be available to Claude.

**What you can rule out.** A missing MCP client isn't the cause. Claude Code has one built in, which is what makes it possible to connect servers and expand its functionality. Look instead at the order of your steps and at the command you typed.

## Check 1: the sequence

The procedure has three steps, in this order:

1. Stop any Claude Code session that is running.
2. Run `claude mcp add`.
3. Restart Claude Code.

The automatic connection to the new server comes with the restart. If you added the server while a session was open and then went back to that same session, stop Claude Code and start it again.

## Check 2: both arguments, in order

`claude mcp add` expects two arguments. The server name comes first, and the command that starts the server comes second:

```bash
claude mcp add <server-name> <command-that-starts-the-server>
```

The name is free-form and can be anything you want, so there is no required value to match. The second argument deserves closer attention, because it has to be the command that starts your MCP server. Confirm that you supplied both, that the name is in front, and that the start command is the right one for the server you meant to connect.

## Confirming the fix

After restarting, ask Claude for a task that one of the server's tools performs, and see whether the tool runs.